Finding one connector's usage in the Claude API's Get Connector Usage endpoint does not require the exact stored name. Letter case is ignored, 'GitHub MCP' finds the rows stored under the normalized name 'github', and a row whose name is an opaque connector id can be found by its `connector_display_name`. Claude Enterprise organizations with a `read:analytics` API key get this matching from `filter[]=connector_name:{value}`.

```
GET /v1/organizations/analytics/connectors?date=2026-06-10&filter[]=connector_name:GitHub
```